At launch, a smart-home voice hub's Python service greets the household with a line from Claude, then loads its plugins, and only afterward sets up monitoring. The developer wants the greeting request to be visible in monitoring along with everything that follows.

The startup order has to change. To trace Anthropic Python SDK calls with OpenTelemetry, the tracer provider (the object that produces and exports spans, the records of operations) must be registered before the first call that should be traced. Since the greeting is that first call, registration moves ahead of it:

```python
provider = TracerProvider()
provider.add_span_processor(SimpleSpanProcessor(ConsoleSpanExporter()))
trace.set_tracer_provider(provider)  # before the first traced call

client = Anthropic()
greeting = client.messages.create(
    model="claude-opus-5-6",
    max_tokens=1024,
    messages=[{"role": "user", "content": "Write a morning greeting"}],
)
```

This version prints each span to the console.